**`client.organization().service_accounts()` (Anthropic Rust SDK)**

An organization's service accounts are reached through this accessor, which carries five methods.

| Method | Request | Awaited type |
| --- | --- | --- |
| `create(ServiceAccountCreateParams)` | `POST /v1/organizations/service_accounts` | `ServiceAccount` |
| `retrieve(ServiceAccountRetrieveParams)` | `GET /v1/organizations/service_accounts/{service_account_id}` | `ServiceAccount` |
| `update(ServiceAccountUpdateParams)` | `POST /v1/organizations/service_accounts/{service_account_id}` | `ServiceAccount` |
| `list(ServiceAccountListParams)` | `GET /v1/organizations/service_accounts` | `Page<ServiceAccount>` |
| `archive(ServiceAccountArchiveParams)` | `POST /v1/organizations/service_accounts/{service_account_id}/archive` | `ServiceAccount` |

The `retrieve` and `update` methods share one path and differ in their HTTP verb and params type.

```rust
// params: ServiceAccountCreateParams; awaiting returns ServiceAccount
client.organization().service_accounts().create(params).await
```